A mistyped profile name can make an API request from the latest Claude Platform `ant` CLI fail or go ahead, depending on how the name was given. Assuming no piped key or token, a set `ANTHROPIC_API_KEY` or `ANTHROPIC_AUTH_TOKEN` prevents that failure when the nonexistent name came from `ANTHROPIC_PROFILE`; with neither set, the request fails. No such fallback exists for a nonexistent profile, or for a signed-out one lacking federation settings, when it is passed with `--profile`.